Sales emails pile up in the shared inbox of a software vendor, and someone copies the sender's name, address, plan of interest and demo request into the CRM by hand. A developer wants a TypeScript script to return those four values for each email.

This is data extraction, one of the uses of structured outputs on the Claude API: the request carries a schema, and Claude answers with JSON that follows it. In the Claude TypeScript SDK, a Zod object defines the fields, `zodOutputFormat()` wraps it, and `client.messages.parse()` returns the validated result in `parsed_output`.

```typescript
import { z } from "zod";
import { zodOutputFormat } from "@anthropic-ai/sdk/helpers/zod";

const ContactInfoSchema = z.object({
  name: z.string(),
  email: z.string(),
  plan_interest: z.string(),
  demo_requested: z.boolean()
});

const client = new Anthropic();

const response = await client.messages.parse({
  model: "claude-opus-5-6",
  max_tokens: 1024,
  messages: [
    { role: "user", content: "Mia Chen (mia@example.com) wants a demo of the Team plan." }
  ],
  output_config: { format: zodOutputFormat(ContactInfoSchema) }
});

console.log(response.parsed_output);
```